A team using Anthropic's On-Call Kit needs to check that its playbooks, drafted from the team's own incident history, actually produce good diagnoses. The check is due at the Phase 3 setup gate, every day of the shadow period, whenever a playbook changes substantially, and after major infrastructure changes, with a quarterly run as a backstop. The procedure is called the replay evaluation, and it is written down in `eval/replay.md` in the anthropics/oncall-kit repository, which is an unmaintained reference implementation.